The `service_account_id` field locates Claude Managed Agents (beta) usage that the legacy Usage and Cost API's usage report doesn't tie to a member or an API key. It applies to sessions started with a workspace key or by a deployment, for which `api_key_id` and `account_id` are both `null`. Its value has the form `svac_...` and belongs to an Anthropic-managed service account. Anthropic creates one such account in every workspace where sessions run.